A ski-resort comparison site covers 22 resorts, and its developer has begun creating a nearly identical research agent for each one: "Resort researcher 1", "Resort researcher 2", and so on.

That list would not fit, and it is not needed. In Claude Managed Agents multiagent sessions (beta), the roster, the agents a coordinator may delegate to, holds up to 20 entries, at most one of them `self` (the coordinator itself). Each rostered agent can be spawned many times, so one researcher entry serves every resort. In Python, where `researcher` is the agent returned by an earlier `client.beta.agents.create()` call:

```python
multiagent={
    "type": "multiagent_20261001",
    "subagents": {"type": "enabled",
                  "predefined_agents": [researcher.id, {"type": "self"}],
                  "inline_agents": {"type": "disabled"}},
    "workflows": {"type": "enabled", "predefined_agents": [researcher.id],
                  "inline_agents": {"type": "disabled"}},
}
```

Each task names its resort. A separate limit caps the session at 25 child threads, idle ones included.